**Omitted keys in a Claude Desktop bootstrap response**

A bootstrap response, the JSON returned by an organization's bootstrap server for a Claude Desktop user, must contain every key that should be applied. A bootstrap-settable key that the response omits is treated as unset and is not inherited from MDM. The response below leaves out `allowedEgressHosts`, so that key is unset even if the MDM profile defines it.

```json
{
  "inferenceProvider": "gateway",
  "inferenceGatewayBaseUrl": "https://YOUR_GATEWAY_HOST",
  "inferenceGatewayAuthScheme": "bearer",
  "inferenceModels": ["claude-sonnet-5"]
}
```